**Q: Hi! I'm building a little progress board on the TypeScript Agent SDK and want to log tasks being created and finished. Do I need two separate parsers for those hooks?**

One function handles both. `TaskCreatedHookInput` (event `"TaskCreated"`) and `TaskCompletedHookInput` (event `"TaskCompleted"`) share the same fields and differ only in `hook_event_name`. Both always include the strings `task_id` and `task_subject`. The strings `task_description`, `teammate_name` and `team_name` are optional. Leave `team_name` out of new code: it has been deprecated since v2.1.178, holds the session-derived team name, and will be removed.

```typescript
function logTask(input: TaskCreatedHookInput | TaskCompletedHookInput) {
  const who = input.teammate_name ?? "(no teammate)";
  console.log(input.hook_event_name, input.task_id, input.task_subject, who);
}
```